Mood tags for a karaoke app's song list come from a weekly bulk Claude job. Whenever an item fails, the developer opens its prompt, hunts for a mistake, often finds none, and loses an afternoon.

The Message Batches API separates two kinds of `"errored"` result. The error type `"invalid_request_error"` means a validation problem, and that request must be fixed first. Any other error type is treated as a server error, and such a request is safe to retry. Those songs can go straight into a resubmission list with no manual inspection. In the Anthropic Python SDK:

```python
retry_ids = []
for result in client.messages.batches.results(message_batch.id):
    if result.result.type == "errored":
        api_error = result.result.error.error
        if api_error.type != "invalid_request_error":
            retry_ids.append(result.custom_id)
```

Only the validation failures left outside `retry_ids` call for the developer's attention.